**Keeping each preserved-thinking fix revertible**

Imagine a harness with two faults that invalidate `thinking` blocks on the Claude API: it hoists mid-conversation system messages into the top-level `system` field, and it removes `tools` to disable tool use. Repairing both in one change leaves no way to tell how much each repair helped, and backing one out means backing out both. Shipping them as two changes, with a fresh measurement after each, keeps attribution and rollback possible. The practice is one cause per diff.